The `forward_metadata` key under `inference.credentials.assertion` selects session metadata for a self-hosted Claude Managed Agents server to pass to its assertion callback. That callback is the HTTP service that returns signed assertions when `inference.credentials.supplier` is `oauth_exchange`. The setting names metadata keys, none by default, and the values for those keys appear in the callback's request body as `session.metadata`. The API caller wrote those values, so they can say anything. Have the callback compare them with your own records before relying on them.